**Q: In a Managed Agents session, where do I slot in the `role: "system"` message with `output_config.effort`? I can't find the spot.**

There isn't one, because Managed Agents doesn't offer per-message effort. That technique, an empty system message that sets a new effort level for later turns of a conversation, is a beta feature of the Messages API on select models, enabled by `mid-conversation-output-config-2026-07-01`.

Managed Agents handles effort at the session level. When a session needs a specific level, override the agent's model settings for that session. If your design depends on raising or lowering effort partway through one conversation while keeping the prompt cache, that capability is available through the Messages API on a supported model and platform.